**An earlier approval does not predict the next call**

Seeing `edit` execute without interruption in a Claude Managed Agents session tells you about that one call and not about the tool in general, if the server is evaluating permissions. The next `edit` call has a different input, and the session holds more content by then. Both factors feed the server's decision, which can come out as run, deny or pause each time. Deciding per call in this way, instead of per tool, is what the `auto` permission policy does.